**How `throttledRequest` decides its wait**

`throttledRequest` is the proactive throttling example in the rate-limiting guide of the Zoom plugin in Anthropic's knowledge-work-plugins repository. When remaining quota falls under 10%, it converts the `X-RateLimit-Reset` Unix timestamp to milliseconds and subtracts the current time. It sleeps only when the result is positive and below 10,000 ms. Without that header it sleeps 1,000 ms. Absent remaining or limit headers are read as 999. Here `sleep(ms)` is the guide's helper that waits for the given milliseconds.

```javascript
if (remaining < limit * 0.1) {
  const resetTs = response.headers.get('X-RateLimit-Reset');
  if (resetTs) {
    const waitMs = (parseInt(resetTs) * 1000) - Date.now();
    if (waitMs > 0 && waitMs < 10000) {
      console.warn(`[${category}] ${remaining}/${limit} remaining — throttling ${waitMs}ms`);
      await sleep(waitMs);
    }
  } else {
    await sleep(1000);
  }
}
```